A code-review bot on Claude Fable 5.1 builds its tools from a live configuration file on every request. Teammates reword tools and toggle them on and off during the day, and long reviews keep losing their earlier reasoning, with `tool_schema_changed` and `tool_set_changed` in the logs.

Both findings come from the prefix check of preserved thinking on the Claude API, which verifies that the context before a replayed `thinking` block is unchanged. The first means a tool's definition was edited, whether description or schema. The second means a plain tool was added or removed. Each invalidates every thinking block produced before the change.

Two habits prevent them. Freeze each tool's text for the life of the conversation: capture the name, description and `input_schema` when a review starts and resend those, so later rewording reaches only new reviews. When availability has to change mid-review, add or withdraw tools by reference and leave the definitions alone.